The Claude Code extension for VS Code ships with its own copy of Claude Code, which it uses for the chat panel that sits next to your open files. Because that copy comes with the extension, the chat panel does not need a separate Claude Code installation. Once the extension is installed, signing in is the one step left before your first conversation.